The minimum SDK for the Claude Managed Agents reference custom tool loop, Anthropic's TypeScript client loop for answering tool calls in beta sessions, is `@anthropic-ai/sdk` 1.19.0. Later versions work too. No earlier release has permission policies on custom tools, the feature under which a custom tool call can pause for approval.

```bash
npm install @anthropic-ai/sdk
```

Confirm that the installed version is 1.19.0 or newer before adopting the loop.